**Q: Which headers does raw video code need in the Zoom Meeting SDK for Windows? I'm mainly unsure what to include for `YUVRawDataI420`.**

For `YUVRawDataI420`, the type that carries raw video frames, include `<zoom_sdk_raw_data_def.h>`. The zoom-meeting-sdk-windows skill in the Zoom plugin (anthropics/knowledge-work-plugins) marks that header as required for the type. Its raw video example includes two more SDK headers, `<rawdata/zoom_rawdata_api.h>` and `<rawdata/rawdata_renderer_interface.h>`:

```cpp
#include <windows.h>
#include <cstdint>
#include <rawdata/zoom_rawdata_api.h>
#include <rawdata/rawdata_renderer_interface.h>
#include <zoom_sdk_raw_data_def.h>  // REQUIRED for YUVRawDataI420
```

The first two SDK headers have a `rawdata/` prefix, while `zoom_sdk_raw_data_def.h` has none. The skill also says that `<windows.h>` must come first and `<cstdint>` second, because the SDK headers use `uint32_t`, and that a wrong include order causes build errors.